**Finding the helper scripts and the Coverage specification**

An application security analyst, Tobiah, has a report from an automated pull request scan. He wants to read the document that the scan points to for the part of the report about coverage, and he also wants to look through the small programs that assist the scan.

Both locations are listed in the `ci-review` skill of the Claude Security plugin, the skill that describes the scan run by the plugin's GitHub Action. The skill gives each a name. REPORT SPEC is the file it references for the report's Coverage section. SCRIPTS is the helper scripts directory.

```
${CLAUDE_PLUGIN_ROOT}/skills/claude-security/specs/report-spec.md
${CLAUDE_PLUGIN_ROOT}/scripts
```

The first line is REPORT SPEC and the second is SCRIPTS. The two are at different depths: the scripts folder is directly under `${CLAUDE_PLUGIN_ROOT}`, while the specification is in the `specs` folder of the `claude-security` skill. These paths are substituted at invocation, and the skill says to use them verbatim.